Before launch, the developer of a tabletop-game campaign tracker wants one function that decides whether a requested file location is safe.

The tracker uses the Claude memory tool, whose file operations run in the application. Recommended safeguards against path traversal (escaping the memory directory) are layered: confirm the path starts with `/memories`, reject sequences such as `../` or `..\\`, watch for the URL-encoded form `%2e%2e%2f`, and resolve the path to canonical form to verify that it stays inside the memory directory. A language's built-in path utilities suit that last step. In Python they are `pathlib.Path.resolve()` and `relative_to()`:

```python
from pathlib import Path

ROOT = Path("/memories").resolve()

def safe_path(path: str) -> Path:
    if not path.startswith("/memories"):
        raise ValueError("path must start with /memories")
    if any(s in path.lower() for s in ("../", "..\\", "%2e%2e%2f")):
        raise ValueError("traversal sequence")
    resolved = Path(path).resolve()
    resolved.relative_to(ROOT)  # raises ValueError if outside
    return resolved
```

Every path in every command goes through this check.